You bring the browser or the desktop yourself, and something has to link it to Claude's browser use tool (for navigating and interacting with webpages) or computer use tool (for screenshot, mouse and keyboard control). In two SDK languages, Python and TypeScript, the Anthropic SDKs include classes that make this link. They are known as the browser and computer use SDK toolsets.